A game studio's support bot runs on Claude Models on Google Cloud (Anthropic managed). During a storage reshuffle, a developer moved the workspace off the studio's own bucket by picking the older data-retention option, intending to flip it back the next week. Now he wants the earlier arrangement again.

The earlier arrangement was Enterprise Frontier Safeguards (EFS), a beta feature whose customer-owned storage keeps Sealed Safety Data in a bucket in the studio's cloud account. The option he picked on the Claude Console's Data retention page was the **Legacy ZDR** card, short for Legacy Zero Data Retention, and selecting it takes the workspace off EFS.

On this platform, the way to use EFS again after **Legacy ZDR** is to create a new workspace on the **Enterprise Frontier Safeguards** card. Before that workspace carries traffic that needs storing in the bucket, confirm that new objects arrive and wait 10 more minutes.